**Turn-scoped system messages**

A turn-scoped system message is a mid-conversation `role: "system"` message with `clear_at: "next_user_message"` set on it. The feature is in beta and needs the `mid-conversation-system-clear-at-2026-08-21` header. Such a message renders for the current turn only, and afterward it stays in the history at no token cost. This suits per-turn reminders: they don't accumulate as the conversation grows, and they invalidate neither the prompt cache nor later thinking blocks.